**A code review comment on a memoized Okta token**

Saving the first Okta JWT in a global variable and returning it forever looks like a harmless optimization, but a reviewer of Claude API federation code should flag it. Anthropic access tokens from Workload Identity Federation are short-lived. In SDKs whose option accepts a function, that function runs again whenever the current access token gets close to expiry, and it should hand back a newly obtained Okta token on each run. The function in question is the token provider, given to the Python SDK as `identity_token_provider`.